**What a Claude Agent SDK stream event contains**

The Python `StreamEvent` and the TypeScript `SDKPartialAssistantMessage` each contain a raw Claude API event. Neither holds accumulated text, so a stream event is not a running copy of the reply so far. With partial messages enabled in the Claude Agent SDK, extracting the text deltas and joining them is the job of your code. In Python, inside the message loop and with `text = ""` set beforehand:

```python
if isinstance(message, StreamEvent):
    event = message.event
    if event.get("type") == "content_block_delta":
        delta = event.get("delta", {})
        if delta.get("type") == "text_delta":
            text += delta.get("text", "")
```